# How to start and stop a cloud recording in the Zoom Video SDK for Web

Anthropic's knowledge-work-plugins GitHub repository contains a partner-built Zoom plugin, and its video-sdk skill includes a guide to controlling cloud recording in the Zoom Video SDK for Web. The guide covers starting, stopping, pausing and resuming a recording, checking its status, recording events and individual recording consent. The steps below follow its basic path.

**1. Confirm the prerequisites.** Cloud recording has to be enabled on your Zoom account. The user also needs recording privileges, which typically means being the host or a manager.

**2. Get the recording client.** The recording client is the object that carries the cloud recording methods. Request it after joining the session.

```javascript
const recordingClient = client.getRecordingClient();
```

**3. Ask whether recording is available.** A false answer from `canStartRecording()` means that cloud recording is not enabled for this session.

```javascript
const canRecord = recordingClient.canStartRecording();

if (!canRecord) {
  console.log('Cloud recording not enabled for this session');
}
```

**4. Start the recording.** The call is awaited, and the guide places it inside try/catch so that a failure is logged.

```javascript
try {
  await recordingClient.startCloudRecording();
  console.log('Recording started');
} catch (error) {
  console.error('Failed to start recording:', error);
}
```

**5. Stop the recording.** Ending it uses the same pattern with a different method.

```javascript
try {
  await recordingClient.stopCloudRecording();
  console.log('Recording stopped');
} catch (error) {
  console.error('Failed to stop recording:', error);
}
```